Claude Duet, Anthropic's research-preview agent powered by Opus 5.5, does its work on its own computer in the cloud, using the apps that the user connects. It messages the user when a task is done or when it needs a decision. According to Anthropic, Claude Duet is always on but uses good judgment about when it reaches out and knows what can wait.